A contractor joining a data team tries to sign in to Claude Code and gets stopped by this message: "You haven't been added to your organization yet." He forwards a screenshot to the administrator, who remembers adding him last week.

Two checks fall to the administrator here. The first is whether he was added in the way that the organization's provisioning mode requires. The provisioning mode is the method the organization uses to bring members in, such as JIT or SCIM provisioning, and the addition has to follow it. The second is whether a seat is available for him. Provisioning and seat assignment are configured at the Claude account level, so that is where the administrator looks to confirm both the method used to add the contractor and the free seat.